**Exercise: fill in the deployment settings for Claude on Google Cloud**

**Task.** A team runs Claude Haiku 4.5, whose Claude API ID is `claude-haiku-4-5-20251001`, from one Java service and one Go service. Write down the model ID, the SDK entry point and the location choices for each of the two offerings: Claude Models on Google Cloud (Anthropic managed) and Claude Models on Google Cloud (Google managed).

**Answer.**

| Setting | Anthropic managed | Google managed |
| --- | --- | --- |
| Model ID | `claude-haiku-4-5-20251001` | `claude-haiku-4-5@20251001` |
| Java | `GoogleCloudBackend` | `VertexBackend` |
| Go | `googlecloud.NewClient()` | `vertex.WithGoogleAuth()` |
| Location | `global` | Global, multi-region, or regional endpoint |

**Reasoning for the model ID.** Claude Haiku 4.5 predates Claude 4.6, so the Google managed rule for earlier models applies: the hyphen directly before the snapshot date turns into `@`, and the other hyphens stay. The Anthropic managed offering takes the Claude API ID with no edit.

**Reasoning for the location.** Only the Google managed column has a decision in it. Its hosts are `aiplatform.googleapis.com`, `aiplatform.us.rep.googleapis.com`, `aiplatform.eu.rep.googleapis.com` and the pattern `{region}-aiplatform.googleapis.com`. The Anthropic managed location is `global`.

**Follow-up.** The team later upgrades to a Claude 4.6 or later model. Which rows change?

The model ID row collapses to a single value. From Claude 4.6 onward, the Claude API ID is what both offerings use, so the `@` rewrite must be limited to earlier models on Google managed. The Java, Go and location rows stay as written, since they follow the offering.